**Writing one config helper for two deployments, one on Amazon Bedrock and one not. Which `multiagent` type should it emit?**

It has to branch by platform. In Claude Managed Agents (beta), `multiagent` is the top-level agent field that lets an agent delegate to other agents, and it has two types. Amazon Bedrock accepts only the older `coordinator` type, and advisor models aren't available there. Other platforms use `multiagent_20261001`, which needs the `managed-agents-2026-04-01` beta header. The SDK sets that header automatically on `client.beta.agents.*` and `client.beta.sessions.*` calls. In Python:

```python
bedrock_block = {"type": "coordinator", "agents": [reviewer.id]}

other_block = {
    "type": "multiagent_20261001",
    "subagents": {"type": "enabled", "predefined_agents": [reviewer.id]},
    "workflows": {"type": "enabled"},
}
```

If the API rejects the type, surface the error and leave your beta headers unchanged.